**Testing OAuth on an MCP server**

A developer debugging a Model Context Protocol (MCP) server that uses OAuth may need to exercise the whole flow, authorize again partway through a session, or work with loopback callbacks. All three are handled by the authorization support of the MCP Inspector (`@modelcontextprotocol/inspector`). The OAuth flags are defined by the Inspector's individual clients and not by the `mcp-inspector` launcher, and the clients do not all define the same set of flags.